**A 400 error at session creation caused by an MCP host**

Creating a multiagent Claude Managed Agents (beta) session can return a 400 error even when the lead agent declares no MCP server. If the environment is `limited`, the host check also covers servers declared by the saved agents in `subagents.predefined_agents` and `workflows.predefined_agents` (type `multiagent_20261001`, unavailable on Amazon Bedrock). One unlisted host is enough to fail the request. The error is avoided when every declared host appears in `allowed_hosts`, or when the environment's networking sets `allow_mcp_servers` to `true`, which disables the check.